**Writing a bug-fixing agent in Python**

Getting Claude to review a file and repair its crashes from Python takes one async function and one loop. The loop runs inside `main()`, `asyncio.run(main())` starts it, and each pass receives a message. The pieces come from the Python Claude Agent SDK: `query` drives the loop, `ClaudeAgentOptions` carries the tool and permission settings, and `AssistantMessage` and `ResultMessage` identify message types.

```python
import asyncio
from claude_agent_sdk import query, ClaudeAgentOptions, AssistantMessage, ResultMessage


async def main():
    async for message in query(
        prompt="Review utils.py for bugs that would cause crashes. Fix any issues you find.",
        options=ClaudeAgentOptions(allowed_tools=["Read", "Glob"], permission_mode="acceptEdits"),
    ):
        print(message)


asyncio.run(main())
```